**Q: I run a docs site. How can I tell which requests in my logs come from Claude Code fetching pages?**

Look at the `User-Agent` header. WebFetch, the built-in Claude Code tool that retrieves web pages, sends a `User-Agent` value that begins with `Claude-User`. Match on that prefix when you filter your logs.

The same requests carry an `Accept` header that ranks Markdown above HTML. If your server supports content negotiation, meaning it picks a response format based on what the client says it prefers, it can return a Markdown version of the page directly to WebFetch instead of the HTML version.